**Q: We're a Claude Enterprise organization. Which roles can I give people when I invite them through the API, and is `write:members` enough on my key?**

Claude Enterprise organizations can request two roles on the Create Invite endpoint of the Claude API (`POST /v1/organizations/invites`): `user` and `managed`. The `developer`, `billing` and `claude_code_user` values are the ones accepted for Console and API organizations.

For the `managed` role, `write:members` alone is not enough. Inviting with `managed` requires the `write:rbac_groups` scope in addition to `write:members`, so check that your key carries both before sending a body such as this one:

```json
{
  "email": "user@example.com",
  "role": "managed"
}
```

A non-empty `rbac_group_ids` array on the invite also needs `write:rbac_groups`.